# Questions about versions and the `/` menu in the Claude Code VS Code extension

Typing `/` in the prompt box of the Claude Code extension for VS Code shows a menu of commands and setup entries. What it offers depends on the extension version.

**On v2.1.274, can I delete a saved memory?**
No. At that version the **Memory** entry turns auto memory on or off. Reading, editing and deleting memories starts at v2.1.275, and auto memory has to be on.

**Which version opens CLAUDE.md files from the menu?**
The **Instructions** entry opens or creates the CLAUDE.md files Claude reads from v2.1.274.

**I can pick an output style. Why can't I build one?**
**Output styles** supports picking from v2.1.257 and building a custom style from v2.1.261.

**When can I change a skill's visibility?**
`/skills` does that from v2.1.280.

**Will updating let me edit a permission rule from managed settings?**
No. **Permissions** (v2.1.269 or later) shows the session's Allow, Ask and Deny rules, and it adds or removes rules only in user, project or local settings. Session-only approvals can't be edited there either.

**Can I change a plugin's hook?**
No. **Hooks** (v2.1.269 or later) displays hooks by event and adds, edits or removes those in user, project and local settings files. Plugin and managed-settings hooks are outside its reach.

**Does Enable Remote Control for all sessions affect my other windows?**
It does from v2.1.261, although the entry itself works from v2.1.203. It connects sessions to Remote Control automatically, including ones already open in VS Code, and turning it off disconnects them.